**Lifecycle dates for Claude on Amazon Bedrock**

Lifecycle dates mark when a Claude model becomes Deprecated or Retired. Amazon Bedrock is a partner-operated platform, and on such platforms the partner chooses these dates, so they can diverge from the Claude API schedule. For a deprecated model such as Claude Sonnet 4.5, a retirement date quoted for the Claude API may therefore not apply on Bedrock. The current Bedrock date for any model is on Amazon Bedrock's model lifecycle page, `https://docs.aws.amazon.com/bedrock/latest/userguide/model-lifecycle.html`.